Merge Organizations on claude.ai, which brings another organization under a parent organization to share single sign-on (SSO) settings, has four requirements. The Team or Enterprise organization that initiates the proposal must have verified domains in its parent organization. All members of the invited organization must have email addresses matching those verified domains. An Admin (for a Claude Console organization) or an Owner (for a Claude organization) of the invited organization must approve. Finally, the invited organization can't already belong to another parent organization.